Step 3 of Anthropic's article "The path to an AI-native SDLC" is to fix the bottleneck picked in Step 2. The team applies its chosen solution to one real change, using its own code and controls. When the step ends, the change is in production and results can be compared to the baseline. A workshop where the team builds a feature together is one option. The article advises checking preparations together two days beforehand and changing the use case if documents or test cases are missing, because there won't be time to create them during the workshop.